After a merger, two publishing houses share a royalty-statement checker. One side reaches Claude through Microsoft Foundry, the other through Claude Models on Google Cloud (Google managed). A developer has to pick one design that lets Claude work through split percentages on both sides, and his first sketch uses Managed Agents.

The Messages API is the design that fits. Thinking, which lets Claude reason through a problem before answering, is available there for all models on both Microsoft Foundry and the Google-managed offering. Neither platform lists Managed Agents for thinking.

In Messages API requests thinking is on by default, and where a model has it off by default the request sets `thinking`, for example `{"type": "adaptive"}`. Thinking in Managed Agents is listed on the Claude API, Claude Platform on AWS and Claude Models on Google Cloud (Anthropic managed).